**Q: I keep `DISABLE_TELEMETRY` set, and someone told me that blocks `/design-sync` from publishing. Do I have to unset it?**

Not if Claude Code is recent enough. Publishing a Design System artifact, the claude.ai copy of your React components, with `/design-sync` requires Claude Code v2.1.334 or later, or v2.1.329 or later with feature-flag fetching on.

On v2.1.334 or later you may leave `DISABLE_TELEMETRY`, `DO_NOT_TRACK`, or `CLAUDE_CODE_DISABLE_FEATURE_FLAGS` set, so update if your version is earlier. One extra condition applies when publishing with any of them set: `ANTHROPIC_BASE_URL` must be unset or pointing at `api.anthropic.com`. After updating or changing the variable, start a new session and run `/design-sync` again.